To trim background load, the maintainer of a beekeeping-supply advice bot changes the credential-renewal job from every few minutes to twice an hour. Some shops' Claude requests then start failing between runs.

The job calls the refresh function from Anthropic's full sample for Linked billing, part of the Claude Platform OAuth beta. That function refreshes only when a customer's access token, the credential that bills that one customer, has less than 10 minutes left. In the Python sample the margin is a constant:

```python
REFRESH_MARGIN_SECONDS = 600
```

A run that finds 20 minutes remaining does nothing, and the token expires before the next run 30 minutes later. The app has to call the refresh function for each customer more often than every 10 minutes, so that a call always falls inside the margin.